**My Zoom GraphQL query only asks for 100 users. How do I write something that pulls every one of them?**

Loop until `pageInfo.hasNextPage` is false. The partner-built Zoom plugin's GraphQL reference gives this JavaScript for the beta API, where `graphqlQuery` is a helper that POSTs the query and variables to `https://api.zoom.us/graphql` and returns `result.data`:

```javascript
async function fetchAllUsers() {
  let allUsers = [];
  let cursor = null;
  let hasNextPage = true;
  
  while (hasNextPage) {
    const result = await graphqlQuery(
      `query($cursor: String) {
        users(first: 100, after: $cursor) {
          edges {
            node { id email firstName lastName }
          }
          pageInfo {
            hasNextPage
            endCursor
          }
        }
      }`,
      { cursor }
    );
    
    allUsers.push(...result.users.edges.map(e => e.node));
    hasNextPage = result.users.pageInfo.hasNextPage;
    cursor = result.users.pageInfo.endCursor;
  }
  
  return allUsers;
}
```

It starts with `cursor = null` and `hasNextPage = true`. Each pass collects the nodes, then takes the next cursor from `pageInfo.endCursor`.